CRM Check is the second step of the deal-sourcing skill in Anthropic's anthropics/financial-services repository, and it takes place before any outreach. The skill tells Claude to search the user's Gmail for prior correspondence with the company or founder and to search Slack for internal mentions or prior discussions about the target. Claude is also told to ask the user, "Have you or your team had any prior contact with [Company]?", and to flag existing relationships, prior passes, or known context.